Starting a presentation from a slide template, rather than facing a blank page, is possible in Claude through a beta that Anthropic announced on September 16, 2026. The feature that provides this starting point is Claude Slides. It appeared in the same changelog entry as Claude Design and Claude Docs, and like those two, its template is in beta on paid Claude plans.